`modernize-transform`, part of Anthropic's Code Modernization plugin, treats the legacy stack as "advisory, never a blocker". Claude is told to try a syntax-only compile of the module being rewritten, but a failure does not end the work. The command explains that legacy code often cannot build locally by nature: CICS and IMS programs have no local translator, and their real runtime is a mainframe that Claude does not have.